An advisor consultation in Claude Managed Agents (beta; advisors are unavailable on Amazon Bedrock) happens when the primary thread asks its advisor model for guidance. It runs as a platform-spawned thread named `anthropic.advisor` that terminates itself on completion. Lifecycle events carry the name as `agent_name`, and the advice delivery carries it as `from_agent_name`. The typical order is:

1. `session.thread_created`
2. `session.thread_status_running`
3. `agent.thread_message_received` (the advice, delivered to the primary thread)
4. `session.thread_status_idle` (`stop_reason: end_turn`)
5. `session.thread_status_terminated`